**Q: Will every commerce-builder command make me re-explain my setup, or is it saved somewhere?**

It is saved in your project. Two commands of the commerce-builder plugin (Claude Code, anthropics/commerce-agents repository), `/scaffold-commerce-agent` and `/review-commerce-agent`, write what they learned to the project's `CLAUDE.md` under this heading:

```markdown
## Commerce agent decision record
```

The other two commands, `/add-commerce-flow` and `/author-commerce-evals`, read that part of `CLAUDE.md` instead of asking you again. The scaffold or the review is the first step in the plugin's suggested path, so the record is written before the commands that read it.